# Test plan for a Python callback handler (Linked billing, beta)

The function under test runs when `auth.claude.com` sends a customer's browser back to your redirect URI, after the customer approves billing Claude API requests to their Claude organization. It uses `httpx2`, which comes with the Anthropic SDK.

```python
import os
import secrets
from pathlib import Path

import httpx2


def handle_callback(params: dict[str, str], state: str, code_verifier: str) -> dict:
    if not secrets.compare_digest(params.get("state", "").encode(), state.encode()):
        raise ValueError("state does not match")
    if params.get("iss") != "https://identity.anthropic.com/users":
        raise ValueError("iss does not match")
    if "error" in params:
        raise PermissionError(params["error"])

    assertion_file = Path(os.environ["CLIENT_ASSERTION_FILE"])

    response = httpx2.post(
        "https://auth.claude.com/v1/oauth/token",
        json={
            "grant_type": "authorization_code",
            "code": params["code"],
            "code_verifier": code_verifier,
            "redirect_uri": "https://app.example.com/claude/billing/callback",
            "client_id": "clid_01ABcDeFgHiJkLmNoPqRsTuV",
            "client_assertion_type": "urn:ietf:params:oauth:client-assertion-type:jwt-bearer",
            "client_assertion": assertion_file.read_text().strip(),
        },
        timeout=10,
    )
    if not response.is_success:
        raise RuntimeError(f"Exchange failed: {response.status_code} {response.text}")
    return response.json()
```

| Case | Expected result | Reason |
| --- | --- | --- |
| `state` absent or different from the stored value | `ValueError`, nothing posted | A matching `state` shows that the same browser came back |
| `iss` absent or different | `ValueError`, nothing posted | `https://identity.anthropic.com/users` shows that Claude sent the callback |
| Valid `state` and `iss`, with `error` in place of a code | `PermissionError` | No connection was made, so the customer must not be recorded as linked |
| Wrong `state` together with `error` | `ValueError` | The checks run in the order `state`, `iss`, `error` |
| Valid callback with a code | One POST whose JSON body has all seven fields | This is the code exchange |
| Exchange answers `unauthorized_client` | `RuntimeError` containing the response text | See below |

The last case usually points at app setup. The app has no operator service account (the account that your back end bills as), it has no default workspace, or that workspace is archived. Whoever reads the failure should look at those settings first.